Local Code sessions in Claude Desktop keep Claude's file tools from modifying folders marked `ro`, and v2.31226.0 (2026-10-08) brought the same protection to SSH sessions in third-party deployments. Two kinds of SSH host fell outside the enforcement: Windows hosts, and hosts carrying their own Claude Code managed settings. Further limits appeared in the help text of the key that holds the `ro` marking, `allowedWorkspaceFolders`.